**"tags: every key must name a tag key defined in claude.ai's settings"**

If this message appears in a `400` response from the Claude Admin API, a project tags (beta) request used a name in its `tags` field that matches none of the organization's tag keys. Fetch the list of tag keys, compare each name that you sent with the `key` values, and make them identical. The error type is `invalid_request_error`, and `error.details.error_code` holds `unknown_tag_key`.